Moving a workload to batch processing means giving up the in-call retry of refusals on those requests, because the Claude API doesn't allow the two together. The same incompatibility covers requests that carry a fallback credit token and requests that use the client-side fallback middleware. In each case, the part that can't be added is the `fallbacks` field of the Messages API, which configures the beta feature called server-side fallback.